`media/` can end up holding objects that Anthropic no longer tracks in a customer-owned Amazon S3 bucket for Enterprise Frontier Safeguards (EFS, in beta). They come from writes that were interrupted or repeated, and they remain encrypted. A cleanup looks for them once a month, but it can leave them in the bucket, and no lifecycle rule in the setup files deletes them.